**Lindy as an executive assistant**

Lindy agents can act as executive assistants, one of three main categories of Claude-powered agents on the Lindy automation platform. According to Anthropic's case study, one executive founder used Lindy to prep daily briefings and manage calendar conflicts. The founder said: "It feels like I'm delegating to a real team member." The arrangement allowed more time for vision, strategy and team development.